Claude's voice mode is presented by Anthropic as a sounding board for problems that are hard to work out by typing. The company's July 23, 2026 announcement says "Some problems you can't type your way through" and names four situations that the feature is for: practicing for an important pitch meeting, deciding between multiple offers, reviewing one's own process out loud, and brainstorming new ideas.